Some people on Hana's customer research team get strong results from Claude Cowork and others don't, and she can't put the difference into words. Telling staff to "use it better" hasn't helped, and she wants a vocabulary for her one-on-one meetings.

The AI Fluency behaviors give her that vocabulary. They are known as the 4 Ds: Delegation, Description, Discernment, and Diligence. Together they describe what fluent Cowork use looks like, and their purpose in a rollout is to give managers and rollout teams something specific to coach toward.

Hana can find them on Claude Academy's "Set up and govern Cowork" page. The item "Explore AI Fluency behaviors," listed under "Train your team," has a "Read the framework" link. After reading it, she can organize her coaching conversations around the four named behaviors.